For rubber duck debugging or pair programming alone, a developer could talk through bugs, features or code changes without lifting hands from the keyboard. That proposal is titled Hands-Free Coding Assistant. A player who wants to steer a story by voice, hearing Claude narrate a choose-your-own-adventure game and a separate voice character for every role, is the audience for the Interactive Storyteller. Anthropic's claude-cookbooks repository suggests both as follow-ups to the voice assistant in its ElevenLabs <> Claude cookbook.